**Q: A colleague told me the form-filling part of Claude's Basic Docs plugin goes beyond US paperwork and handles German forms too. True?**

A: Your colleague is right. The component in question is `basicdocs-forms`, and the Claude marketplace listing for Basic Docs says it covers forms of Germany and other countries in addition to American ones. The US forms it names are the W-9, the I-9, the USCIS forms I-130 and N-400, and the U.S. passport application (DS-11). The component finds the form for a task and fills it out from the chat. According to the listing, Basic Docs is not legal advice and hands nothing in.